A language school runs conversation hours on Zoom, and its Windows helper app posts vocabulary with accented letters and non-Latin scripts. Before storing and sending those words, Farid wants to know which kind of C++ string to hold them in.

For proper Unicode support in Zoom Windows Meeting SDK chat, the advice is to use `wchar_t*` and `std::wstring`. It appears among the common pitfalls in the chat example of the partner-built Zoom plugin, in Anthropic's knowledge-work-plugins repository.

The example's own code follows it. Its `sendMessageToAll` helper accepts a `const wchar_t*` message, its message literals carry the `L` prefix, and its listener prints incoming chat with `std::wcout`. Farid declares his text as wide characters and hands it to `SetContent` on the message builder, `IChatMsgInfoBuilder`:

```cpp
const wchar_t* content = L"Word of the day: café";
builder->SetContent(content);
```